# Worked Example: A Renewal-Scoring Plugin in Claude

Dana leads a sales team whose company is on the Claude Team plan. She builds a plugin, meaning a group of files that teaches Claude a specific job. Its skills hold the team's scoring criteria, and its connectors, which link Claude to outside tools, pull from the CRM and the analytics dashboard. She runs it like this:

```
/renewal-score Meridian Health
```

**Using it.** Dana first tries the skill in a conversation. She has no need to build a second version for other work, since a plugin's skills are available in tasks and in Claude Code too.

**Piloting it.** Two reps agree to test the plugin. Team and Enterprise plans offer a Share option for giving a plugin to specific people, and Dana's plan qualifies, so she selects Share and picks those two colleagues.

**Planning for change.** The pilot shows that the scoring criteria will keep being revised. Dana decides to host the plugin on GitHub, the route that lets teammates get her updates.

**Leaving something out.** Dana also has a personal preference for how Claude formats summaries for her, whether the subject is renewals, hiring, or meeting notes. The preference has nothing to do with renewal scoring in particular. Claude allows a skill or a connector to be added by itself, outside any plugin, for personal context that applies across everything a person does in Claude. She adds the formatting preference as a standalone skill and keeps the plugin to the team's process.